Claude Code Desktop is the graphical version of Claude Code, running the same underlying engine as the CLI. It offers visual diff review, so changes can be inspected in a diff viewer, and it supports parallel sessions. Desktop also includes computer use, the feature that lets Claude open apps and control the screen on macOS, on a supported plan. In exchange for this visual review, it gives up some CLI-only features: scripting and the Agent SDK are available only in the CLI.